Appending the same reminder after each round of tool results might look as though it would fill the prompt with duplicates. It doesn't when each copy is turn-scoped, because only copies after the final user message reach the model. An application on the Messages API therefore keeps the old copies in `messages` and adds a new one. Each copy is a system message carrying `clear_at: "next_user_message"`, a beta setting that needs the `mid-conversation-system-clear-at-2026-08-21` header.